A password typed into an Agent Skill's script is exposed in two places: Git history and the context window. The same is true of API keys and tokens in any Skill file, and enterprise reviewers rate them High under the hardcoded credentials indicator. A different danger, possible exfiltration of data, arises when the Skill contains URLs, API endpoints, or calls made with `curl`, `fetch` or `requests`. The risk tier assessment names that indicator network access patterns and also rates it High.